A first-year law student has noticed that when a study tool simply hands him the answer, he forgets it by class time. He wants to be questioned hard on torts and to learn where his practice memo is weak without having it rewritten for him.

Two agents in the `law-student` plugin of Anthropic's Claude for Legal deliberately hold back from doing the student's work. With Socratic Drill Sergeant, the agent asks, the student answers, and the agent pushes back, but it does not give the answer. Legal Writing Critic gives structural feedback on a draft and never rewrites it.

```
/law-student:socratic-drill
/law-student:legal-writing
```

He runs the first to test his reasoning on torts and the second on his memo, then makes the revisions himself.